**Telling identity-provider groups from directly created groups**

A Claude Enterprise organization may have RBAC Groups that its identity provider provisioned alongside groups created directly, whether in the admin settings or through the Claude API. The first kind is marked `"scim"` and the second kind is marked `"direct"`. Both markers are values of `source_type` on the `RBACGroup` object. Organizations outside Claude Enterprise do not have the RBAC Groups API.